Reviewing a draft drug trial protocol, a biostatistician worries that people who vanish midway will leave holes in the outcome data. He asks the writing team what the document should say about this.

The FDA clinical protocol template in the clinical-trial-protocol skill (anthropics/healthcare GitHub repository), a suggested format for Phase 2 and 3 NIH-funded IND/IDE trials, covers it in Section 7.3, Lost to Follow-Up. The protocol should describe two things there. One is the nature and duration of study follow-up. The other is the plan to minimize both loss to follow-up and missing data.

The template gives a reason that matches the biostatistician's concern: validity of the study is a potential issue when participants are lost to follow-up, because information important to the endpoint evaluation is then lost. The team therefore adds a description of how long follow-up lasts and how they will limit gaps.